A platform engineer has a script that spots abnormal error rates and a config file of allowed responses, but no glue between them. His draft starts Claude with the same broad permissions every time.

In the example from Claude Academy's AI-native SDLC playbook, a scheduled job runs the detection script each hour. The script prints its verdict as JSON:

```json
{"tier": "3sigma", "rule": "reading above 3 sigma", "reading": 1.9, "mean": 0.2, "sigma": 0.02}
```

The job looks up the printed tier in bands.yaml, the version-controlled tier config, and starts Claude with that tier's tools or routes. Here the matching entry is:

```yaml
  3sigma: { action: propose,
            routes: [pull_request, runbook:rollback-deploy] }
```

For this propose tier, Claude's allowlist holds `gh pr create` and the one command that triggers the runbook, which was approved in advance.